# Design note: upgrading a Go research assistant built on the tool runner

**Context.** The service runs multi-turn conversations through the tool runner of the Anthropic Go SDK and lets Claude read pages with the web fetch tool. It is pinned to 1.71.0. This note records which later additions the team wants and the status each had on release.

**Compaction.** Version 1.73.0 (2026-09-15) added the `compaction` parameter and signed compaction blocks. Both were marked beta, so the design keeps them behind a feature flag. The tool runner method `CompactBeforeNextTurn()` came one release later, in 1.74.0 (2026-09-18), which means 1.73.0 alone does not give the runner that method.

**Web fetch.** Two additions apply. The tool's error codes gained `content_too_large` in 1.72.0 (2026-09-10), and the service's error handling needs a case for it. The tool itself gained `url_sources` in 1.73.0.

**Cache diagnostics.** Release 1.76.0 (2026-09-28) made this feature generally available. The `diagnostics` field appeared on the request type, `MessageCreateParams`, and on the response type, `Message`. The design uses it without a flag.

**Summary of first releases.**

- `content_too_large`: 1.72.0
- `url_sources`, `compaction` (beta), signed compaction blocks (beta): 1.73.0
- `CompactBeforeNextTurn()`: 1.74.0
- `diagnostics`, generally available: 1.76.0

**Decision.** The service must move to a release no older than 1.76.0, the first that contained all of these items.